**Null and "0" in `estimated_overage_spend` and `attributed_list_price`.** Both monetary fields of the Claude API's beta Get Skill Usage endpoint (`GET /v1/organizations/analytics/skills`; Claude Enterprise, `read:analytics` scope) are null when spend reporting is not enabled for the organization. They are also null on `office_agent` product cuts dated before 2026-06-18, the Office Agent attribution data-start. A value of "0" differs from null. In `estimated_overage_spend` it means no overage spend was attributed, and in `attributed_list_price` it means attributable usage existed but none was attributed to this skill.